**What is a `BetaManagedAgentsMemoryStoreResource`?**

*I ran into this type name while reading about session resources. Is it the session's GitHub repo under another name?*

It is a different kind of resource. In the Claude API's Managed Agents beta, a `BetaManagedAgentsMemoryStoreResource` object represents a memory store attached to an agent session. Repositories have their own type, `BetaManagedAgentsGitHubRepositoryResource`, and there is also a `BetaManagedAgentsFileResource` type. All three are listed as return types of the Update Session Resource endpoint, `POST /v1/sessions/{session_id}/resources/{resource_id}`, which may be where you saw it. That endpoint sets a new `authorization_token` on a resource, and token rotation currently works only for `github_repository` resources, so it doesn't apply to a memory store.